To get `config.json` files out of a wholly gitignored `vendor` directory and into Claude Code worktrees, spell out the directory in the pattern:

```text
vendor/**/config.json
```

The shorter `**/config.json` doesn't reach them. A leading `**/` enters a fully ignored directory only if that directory matches the pattern itself or, since v2.1.239, its path contains the first name following `**/`. That second rule is why `**/.claude/skills/*.md` copies from an ignored `.claude/`. Such patterns belong in the `.worktreeinclude` file, which selects gitignored files to copy into new worktrees.